**Submit for review while the OAuth app is in review**

**Submit for review**, under **Connectors** on an OAuth app's **Settings** tab in the Claude Console, requests Anthropic's review of connectors for the beta **Continue with Claude** sign-up dialog box. If the app is already in review, this button might be available. Using it from your organization's default workspace adds the connectors to the same review as the app.